Between service calls, an electrician who employs six people has a minute to learn whether payday is safe. He does not want to dig through a forecast for the answer.

The plan-payroll skill in Anthropic's Small Business plugin tells Claude to state the cash verdict in one line before anything else. The verdict is one of three: covered, tight, or short by a named dollar amount on a named date.

A gate follows, which is a point where the chain waits for the owner. If payroll is comfortably covered, Claude asks whether to skip the collection step and go straight to the run. If there is a gap, Claude presents it and waits for an explicit "see what we can collect" before Step 2, where overdue-invoice reminders are drafted. The electrician decides whether collection work begins.